**I want the Claude Managed Agents toolset on, except for one or two tools. Is it all-or-nothing?**

You can control tools one at a time. The `agent_toolset_20260401` entry in an agent's `tools` array has two places for settings. `default_config` holds the defaults for `enabled` and `permission_policy`. The `configs` array then targets individual tools by `name`.

Here is the entry as you would place it in `tools` when calling `client.beta.agents.create` in the TypeScript SDK:

```typescript
{
  type: "agent_toolset_20260401",
  default_config: { enabled: true, permission_policy: { type: "auto" } },
  configs: [
    { name: "web_fetch", enabled: false },
    { name: "web_search", enabled: false },
  ],
}
```

With this setup the default is enabled under the `auto` policy, while `web_fetch` and `web_search` are each turned off by name.